A stateless protocol, as the Model Context Protocol (MCP) proposal SEP-2575 uses the term, is a communication protocol in which the receiver must not retain session state from previous requests. The sender transfers the relevant session state to the receiver so that every request can be understood in isolation, without reference to state that the receiver kept from earlier requests. SEP-2575, "Make MCP Stateless" (created 2025-06-18, status Final), takes this definition from Wikipedia.